**Where can I confirm that Claude is having a real outage?**

*When Claude misbehaves, I want to know whether it's a confirmed problem on Anthropic's side before I start debugging my own setup.*

Go to status.claude.com. It lists confirmed service incidents, which are disruptions where Claude is unavailable or significantly degraded for all or most users because of actual technical problems with its systems. For any active incident, the page gives real-time updates on scope, impact, and progress toward a resolution. One thing you won't find there is a capacity constraint, the temporary condition caused by high system-wide demand, since that is normal load management and not an incident.